**Why does one idle event show a refusal with no category while another shows no refusal at all? Using the Java SDK.**

The idle reason determines it. In Claude Managed Agents with async tools (beta), idle events report a refusal in `stopDetails`, the Java and PHP name for `stop_details` (`StopDetails` in C# and Go). A `requires_action` idle event, sent when a call waits on you, reports the refusal even if it came with no category or explanation. An `end_turn` idle event reports it only when the refusal supplied a category or an explanation. Expect duplicates too: later idle events can repeat the report until the next model request, so each one shouldn't be counted as a separate refusal.